# Review Guide: Checking a Branching Command

These checks apply to a Claude Code slash command that branches on a user's answer to AskUserQuestion, the tool that asks questions with selectable options. They draw on the interactive-commands reference of the command-development skill (plugin-dev plugin, anthropics/claude-plugins-official), whose "Conditional Question Flow" pattern (Pattern 3) opens with this question:

```markdown
Question: "How complex is your deployment?"
Header: "Complexity"
Options:
  - Simple (Single server, straightforward)
  - Standard (Multiple servers, load balancing)
  - Complex (Microservices, orchestration)
```

**Is the question complete and the header clear?** The reference rejects "Database?" as too vague, "DB" as an unclear abbreviation, and "Option 1" as not descriptive. It holds up "Which database should we use for this project?" with the header "Database" and descriptive options as the good form.

**Are the labels short and specific?** The recommendation is 1-5 words per label, descriptive, with no jargon unless context explains it. "Simple", "Standard" and "Complex" are one word each.

**Does each question allow the right number of selections?** Set `multiSelect: true` when any combination is valid, as with "Which features do you want to enable?", where the user may choose none, some or all. Use `multiSelect: false` when the choices exclude one another, as with an authentication method.

**Does every answer have a branch?** Pattern 3 defines one for each option:

- "Simple" ends the questioning and uses a minimal configuration.
- "Standard" asks about load balancing strategy and scaling policy.
- "Complex" asks about orchestration platform (Kubernetes, Docker Swarm), service mesh (Istio, Linkerd, None), monitoring (Prometheus, Datadog, CloudWatch) and logging aggregation.

The command finishes by generating configuration appropriate for the complexity level that the user selected.